An explicit yes is needed before Claude records that a company accepted a settlement or changes the matter's materiality because of that acceptance. The requirement covers three situations: accepting an offer, executing a settlement agreement and authorizing acceptance in principle. Offers and counters can be logged without it. The rule is called the settlement-acceptance gate, and it is part of the `matter-update` skill in the litigation-legal plugin of anthropics/claude-for-legal.